Three requests sit on the desk of an engineer at a subtitle-generation service that runs Claude on Amazon Bedrock. They ask for Enterprise Frontier Safeguards (EFS), zero data retention (ZDR) for the studios that use the product, and ZDR for the company's in-house tools. His instinct is to register the AWS account ID in Anthropic's Verification Portal once and be done.

That is how a linked cloud account, an account the organization has proved it administers, normally begins. For EFS or ZDR on Amazon Bedrock, however, the link starts from AWS, and each request has its own route:

| Goal on Amazon Bedrock | What to do |
| --- | --- |
| EFS | Follow "Enterprise Frontier Safeguards on Amazon Bedrock" |
| ZDR for end customers | Follow "Set up ZDR for your end customers" |
| ZDR for the company's own use | Ask the Anthropic account team how to start |